**The "other" column in a museum guide's dashboard**

A museum's chat guide answers visitors' questions about paintings, using the Claude API with thinking turned on. Its developer built a small dashboard that counts the pieces of each response by kind, with one column for thinking and a catch-all column for anything unrecognized. The catch-all is wired to an alert, on the assumption that thinking produces only one kind of piece.

Thinking has two kinds. Alongside thinking blocks, a Claude API response can contain redacted thinking blocks. They are a documented kind of block, covered by the same set of rules as thinking blocks: summaries, signatures, streaming and sending blocks back.

The fix is to give redacted thinking blocks their own column and take them out of the alert. The developer also reviews the guide's response-handling code so that it recognizes both kinds.